**I've been forcing tool calls through `tool_choice` on the Claude API. Does that change the token overhead compared with letting Claude decide?**

It does. The special system prompt that the API adds when you pass `tools` has two sizes: one count for a `tool_choice` of `auto` (the default, where Claude decides) or `none`, and another for `any` or `tool`. On every model with both counts listed, the `any`/`tool` figure is higher, though the gap varies. Claude Opus 5 goes from 286 to 406 tokens, Claude Opus 4.6 from 497 to 589, and Claude Opus 4.1 only from 313 to 315. All of these counts assume at least one tool is provided.